The documented example for `anthropic_beta_environment`, a resource in the Anthropic Terraform provider, shows how to install packages in a cloud environment under `limited` networking. It sets `allow_package_managers` to `true`, lists a domain in `allowed_hosts`, and names Python packages under `pip`. The name, host and packages are sample values.

```terraform
resource "anthropic_beta_environment" "example_beta_environment" {
  name = "python-data-analysis"
  config = {
    cloud = {
      networking = {
        limited = {
          allow_package_managers = true
          allowed_hosts          = ["api.example.com"]
        }
      }
      packages = { pip = ["pandas", "numpy"] }
    }
  }
  description = "Python environment with data-analysis packages."
}
```